**The brief file and the chat reply compared**

A run of the estate-and-tax-brief skill, from Anthropic's Claude for Financial Advisors plugin, produces a markdown brief on a household's estate plan and accounts, followed by a chat reply to the advisor. The two share an opening and differ in most other respects.

*What they share.* Both start from one Executive Summary: two or three sentences in plain English on the household's overall estate-funding picture, which admits it when a source never answered. The skill's Summary-First Convention has the chat reuse those same sentences instead of composing a second summary.

*What comes before the summary.* In the file, only three things may: the title, a prepared-on or confidentiality line, and the standing not-legal-advice note, placed directly above the summary. No content section is allowed there. The chat reply opens with the summary itself.

*Who may read it.* Other people may read the file without the conversation around it. For that reason the file itself must state that it is a summary supporting the advisor's review, that it flags items for discussion with the household's estate attorney, and that it is not legal advice or a legal review of the plan. Because estate, beneficiary and meeting-note data is confidential, it holds only what the review needs.

*Where the detail lives.* The comparison table and the flags remain in the file, and Claude is told not to walk the advisor through them in chat. The file also keeps provenance. A citation stays with its value or in a numbered note under the table, carrying system name, citation id and page, with only the document's name shortened. Links appear whole beside the system's name in the Actual titling / beneficiary cell, on a section's first line, or in a "Nothing found" sentence or pending marker, and never as a list of their own.